**I thought `input_transformations` was the only signal the preserved-thinking self-test gives. Does anything say what kind of edit happened?**

On the Claude API there is also a diagnosis header, and it names the shape of the edit. The `drop_block_probe.py` self-test mints a thinking block, then replays it after changing the first user message. For that replay, the header is expected to name:

```text
pattern=first_message_rewritten
```

It arrives alongside the single `thinking_dropped` entry with `reason: "prefix_binding_mismatch"` in `input_transformations`. The entry reports that the block was dropped because the history before it changed, and the header identifies which edit caused it. The header expectation is specific to the Claude API, and the check itself applies only to preserved-thinking models such as Claude Fable 5.2.